### There's a three-day hole in our Activity Feed. How can I tell whether someone switched the Compliance API off?

Look in the feed for this activity around the edges of the gap:

```
org_compliance_api_settings_updated
```

Whenever the Compliance API is turned off, or turned back on, in Claude Console, the Activity Feed records the change under that name, showing who changed the setting and when. The disable is captured as an exception to the usual rule that activity goes unrecorded while the Compliance API is off. If a toggle explains your hole, you should find one such activity where it starts and another where recording resumed. Access Transparency events are also an exception and may appear inside the gap. The activity that went unrecorded during those days can't be recovered.